**`git-subdir` plugin source**

The `git-subdir` plugin source in a Claude Code `marketplace.json` installs a plugin from one subdirectory of a git repository. The `url` field accepts either a full git URL or GitHub `owner/repo` shorthand. The `path` field is the subdirectory that contains the plugin, and Claude Code installs only that subdirectory.

```json
{
  "name": "formatter",
  "source": {
    "source": "git-subdir",
    "url": "https://github.com/your-org/monorepo.git",
    "path": "tools/formatter"
  }
}
```